A platform engineer at a publishing house, Dele, has a rule that lets Claude's sessions reach a certain host. He now wants the rule to block that host, and his scripts already refer to the rule by its identifier.

He can change the rule in place with Update Bundle Domain, part of Anthropic's beta Claude Tag API. A Bundle Domain is a Bundle's entry that allows or blocks requests.

```http
POST /v1/organizations/claude_tag/bundles/{bundle_id}/domains/{domain_id}
```

The Bundle Domain keeps its identifier, so his scripts still point at the right entry. Any field that he leaves out is unchanged, and the same holds for fields inside `match`. One case needs more than the single field: a change of `action` must also send `ports`, `methods`, and `path_patterns`. Since Dele is changing `action`, his request carries all four.